A junior developer, Sanjay, picks a slash command in the CLI of the example Python client from the Claude Academy course on Claude with Google Cloud's Vertex AI. A tidy document appears, and he wants to explain to a teammate what happened in between.

The command he chose is an MCP (Model Context Protocol) prompt, a reusable set of messages defined on the MCP server. Once he has selected a prompt like "format" and chosen values for its required arguments, this client's flow has four steps. First, the prompt is retrieved with his arguments interpolated. Second, the complete prompt is sent to Claude. Third, Claude executes whatever tool calls are necessary to fulfill the request. Fourth, the formatted result is returned. Sanjay's only inputs were the command and the document he selected.